A landlord who owns a few rental units already uses Claude and wishes it could go through her paperwork and pull out the dates she needs to watch. She wants something she can add to Claude that is built for reading contracts.

Revalidata Contracts is listed for that purpose in the Claude plugin marketplace at claude.com/marketplace/plugins/prism-mcp. Its subtitle there is "Revalidata – Contract Deadline Reader", and its pitch opens with the line "Give your AI agent a contract reader." The listing page carries an "Add to Claude" button.

One detail helps when searching for it: the marketplace address ends in prism-mcp, while the name displayed on the page is Revalidata Contracts. The plugin's tools also start with the prefix prism_, for example prism_review_contract.